When a Cube financial model needs a new formula, dimension or tag, Claude can create it. Three tool names line up with those additions: `create_formula`, `create_dimension` and `create_tag`. All three belong to the Cube MCP server, the connection between Claude and Cube that is offered through the Cube Software listing in the Claude marketplace.